Fatima administers her company's webinar account. Her questions are about the account itself: adding and removing colleagues, checking organization details, setting up or removing webhooks, and looking up jobs and their tasks.

The Livestorm plugin listed in the Claude marketplace names eight tools in these areas:

```
livestorm_create_user
livestorm_delete_user
livestorm_get_current_user
livestorm_get_organization
livestorm_create_webhook
livestorm_delete_webhook
livestorm_get_job
livestorm_list_job_tasks
```

Three concern users, one the organization, two webhooks, and two jobs and their tasks. Users and webhooks each have a create tool and a delete tool. The listing's Team Management example prompt is close to Fatima's daily work: "List all team members with admin role across our Livestorm organization."